The **Connect workload** wizard in the Claude Console ends with a test snippet, and its IDs need to reach your Idira Secure Workload Access (SWA) workload as environment variables. The federation rule's ID goes in `ANTHROPIC_FEDERATION_RULE_ID`, the organization's in `ANTHROPIC_ORGANIZATION_ID`, the Anthropic service account's in `ANTHROPIC_SERVICE_ACCOUNT_ID`, and the workspace's in `ANTHROPIC_WORKSPACE_ID`. Once `ANTHROPIC_IDENTITY_TOKEN_FILE` also points at spiffe-helper's token file, Python code can use Workload Identity Federation by calling `anthropic.Anthropic()` with empty parentheses.